Sofia wants to install two plugins in Claude Code, one from her own team and one from another group. A plugin is an installable bundle of skills, hooks, subagents, and MCP servers, and each of these two includes a skill for reviewing code. She considers asking one author to rename theirs so the commands don't collide.

No rename is needed, because skills that come from a Claude Code plugin are namespaced. The command carries the plugin's name, then a colon, then the skill's name. A review skill from a plugin called `my-plugin` looks like this:

```
/my-plugin:review
```

The other group's review skill sits under its own plugin's name in the same way. This namespacing is what allows multiple plugins to coexist, so Sofia installs both and types the prefixed command for whichever review she wants.